**Before I let Claude touch our Masnet account, I want to check something. If the plugin drafts a quote, I still have to confirm it myself, right?**

Right. The Masnet plugin for Claude, which works with Chile's public procurement, can prepare emails, decisions, bid lines and quotes, and you confirm those in Masnet. A second group of actions works differently: the plugin can leave notes, reminders and marks, and these can be undone for 24 hours. Both groups depend on your authorization. So a reminder or a mark is left in Masnet with a 24-hour period for reversing it, while a quote or a bid line is prepared for your confirmation.